A platform engineer at a software company automates new-team setup. The plan has the pipeline create a collection of Claude plugins, link it to the team's Git repository, and decide who gets its plugins by default.

Only part of that plan fits the API. Such a collection is a plugin marketplace. The Claude Enterprise Plugins API reads marketplaces and sets an organization marketplace's default installation setting, but creating a marketplace, connecting it to a repository and deleting it all happen in claude.ai.

So the setup splits in two. An admin creates and connects the marketplace in claude.ai. The pipeline then finds its ID with `GET /v1/organizations/plugin_marketplaces` and sets `default_installation_preference` with `POST /v1/organizations/plugin_marketplaces/{marketplace_id}`. Teardown also needs a step in claude.ai for the deletion.